**Q: I run a solo IP practice. I figure the ip-legal plugin gives everyone the same chain of approvers, so I'll just list myself at every level?**

It doesn't use one form for everyone. The `cold-start-interview` skill in Anthropic's ip-legal plugin (claude-for-legal repository) tells Claude to write the profile's approval matrix according to the practice setting given in Part 0 of the interview. For a solo or small firm, the matrix is consult-based. The approver chain is the form for in-house, midsize or large practices. The skill adds "Do not mix," so a solo practitioner's profile should carry the consult-based matrix alone.